**A nightly script that depends on a saved login**

Farah runs a nightly job that calls Claude Code non-interactively with `claude -p`, using her stored claude.ai sign-in. She keeps a calendar reminder that only guesses when the login will run out.

Claude Code can report the date itself. Version 2.1.318 (November 4, 2026) added the date a stored claude.ai sign-in ends in two places, under two different names:

- `claude auth status` reports it as `loginExpiresAt`.
- `claude -p` JSON results carry it as `credential_expires_at`.

The same release added a one-line warning to `claude -p` text output. It is written to stderr and starts appearing 10 days before the stored sign-in ends. If Farah's job uses JSON results, it can read `credential_expires_at` on each run. If it uses text output, she should keep stderr in her logs so that she sees the warning.